**Which Anthropic roles can permanently delete files, and can they touch what our reviewers wrote?**

*Mapping permissions for an EFS S3 bucket. I assumed nothing in it could be hard-deleted.*

That's true only of `slab/`. In a customer-owned Amazon S3 bucket for Enterprise Frontier Safeguards (EFS, beta), the `NobodyHardDeletesSlabVersions` statement denies `s3:DeleteObjectVersion` under that prefix, and the bucket policy has nothing like it for any other prefix. Elsewhere:

* The media-erasure role can permanently delete object versions under `media/`.
* The transcripts and review roles can permanently delete Transcripts, Safety Cases, summaries, and Safety Notices.

Your team's responses are the exception to the second item. The transcripts and review roles can't permanently delete them.